**Console sign-in without a new API key**

Going through his organization's API keys, Rafael finds several that nobody remembers making. They turn out to come from colleagues signing in to Claude Desktop on the nonprofit's third-party (3P) deployment.

Earlier versions created an API key in the organization when someone used "Sign in with Claude Console". Claude Desktop v3.1623.0 (2026-10-20) changed that option to keep the user's sign-in instead of creating a key.

Updating does not switch people over by itself. The app keeps using a key created by an earlier version until the user next signs in. Before Rafael treats those older keys as unused, he asks each colleague to update to v3.1623.0 or later and go through "Sign in with Claude Console" again.